An administrator deploying the Claude for Office add-in has to control which of its features users get and when those features apply. The add-in handles this with allow and deny statements, described as IAM-shaped and collected in a JSON list. The claude-for-msft-365-install plugin, published in Anthropic's `anthropics/financial-services` repository, helps build that list and presents it as the add-in's way of controlling access going forward. The setting that holds the list is named `access_policies`.